A hobbyist programmer spends his evenings in the Claude desktop app and wants to build something that changes how the chat window looks. He has never written a plugin and would rather start from working code than from a blank file.

Theme Examples, a plugin in the Claude marketplace, fits that purpose. It is offered as an example plugin to read, copy and change, so he can study how it is put together, take a copy and alter it for his own ideas. The plugin itself puts animated backdrops behind the chat in the desktop app. There are thirty-eight of them, and they come with frosted-glass panels. He can add it from its marketplace page with the Add to Claude link and see the backdrops for himself before changing anything.